**Why Claude Code uses a different effort level than expected**

Claude Code may run a model at an effort level other than the expected one because the user's organization has limited effort for that model. It says so directly, naming the model and both levels:

```
Your organization limits effort for <model>, so Claude Code is using '<level>' instead of '<level>'
```

A 400 error worded `API Error: 400 Invalid effort level` leads to the same topic, even though its text does not mention an organization. The feature behind both messages is called organization effort limits.